# Troubleshooting: async Claude calls slow down while streams are open (Java)

**Symptom.** A service built on the Anthropic Java SDK's asynchronous client runs well until several streams are open at once. At that point, unrelated async calls are delayed.

**Setup that causes it.**

```java
Executor pool = Executors.newFixedThreadPool(4);

AnthropicClientAsync client = AnthropicOkHttpClientAsync.builder()
    .fromEnv()
    .completionExecutor(pool)
    .streamHandlerExecutor(pool)
    .build();
```

**Cause.** The completion executor starts async requests and processes their responses. The `streamHandlerExecutor` runs the handlers passed to `subscribe()` on the `AsyncStreamResponse` that an async `createStreaming` call returns. An async stream keeps a `streamHandlerExecutor` thread until the stream ends. When one bounded pool fills both roles, a handful of streams can occupy all of its threads, and every other async call waits.

**Fixes.**

1. Give the two settings different executors. (`completionExecutor` is available in the latest version of the Java SDK.)
2. Remove the `streamHandlerExecutor` line. By default, async streaming runs on a cached thread pool that is dedicated to the client, so the calling thread isn't blocked.
3. If only one stream needs its own executor, hand it to `subscribe()` as the second argument and leave the client-wide setting alone.

**Watching streams finish.** Chain a future onto the subscription to see when each stream ends and whether it failed. A non-null `error` signals failure:

```java
client.messages().createStreaming(params)
    .subscribe(chunk -> IO.println(chunk))
    .onCompleteFuture()
    .whenComplete((unused, error) -> {
        if (error != null) {
            IO.println("Stream failed");
        } else {
            IO.println("Stream ended");
        }
    });
```

Here `params` is a `MessageCreateParams`. Before JDK 25, substitute `System.out.println` for `IO.println`.